Hannah, a freelance Python developer, has written a standalone routine for Anthropic's Python SDK that takes a tool object and turns it into a dictionary. She also has a second routine that only a few related classes ever call. She asks where each one should live.

The CLAUDE.md contributor guide in anthropics/anthropic-sdk-python answers both. A function with one clear primary argument that is an instance of one of the SDK's classes is a method on that class. The guide's example is exactly her case:

```python
tool.to_dict()       # preferred
tool_to_dict(tool)   # not this
```

Her second routine falls under the rule for shared helpers. A helper called only from classes that share a base class becomes a private method on that base. Hannah moves the first routine onto the tool class and the second onto the common base.